**What's the key rotation schedule for Claude through Google Cloud?**

*I handle secrets for my team. We just subscribed to Claude Models on Google Cloud (Anthropic managed), and I want to add its API keys to our rotation job. Where do I find them?*

You won't find any, because this offering doesn't use API keys. Setup creates a new Anthropic organization for your Google Cloud project, and the Claude Console doesn't let you create keys for that organization. Requests authenticate with Google OAuth 2.0 access tokens instead.

Supplying Anthropic-style secrets changes nothing for the SDK client built for this offering (`AnthropicGoogleCloud` in Python). It ignores both `ANTHROPIC_API_KEY` and `ANTHROPIC_AUTH_TOKEN`. Unless you pass a token provider or credentials object, it gets its token from Google's Application Default Credentials.